A university lab vets student-contributed repositories with a scheduled review agent. The lab's administrator has two concerns: the job should act the same on her laptop as on the cron server, and a contributed repository should not be able to slip instructions into its own review through configuration files.

One Claude Agent SDK option addresses both. `setting_sources=[]` keeps the run off the machine's filesystem settings, so both machines behave alike.

```python
options = ClaudeAgentOptions(
    cwd=str(repo),
    setting_sources=[],
)
```

Because `cwd` is the repository under review (`repo` in this Python snippet), that repository's `.claude/settings.json` and `CLAUDE.md` sit in the agent's working directory. The empty list keeps both out of the session. The Claude Cookbook scheduled repository reviewer sets it for this reason: a repository you don't control should not configure its own reviewer.